`MCP_TIMEOUT` is an environment variable that sets, in milliseconds, how long Claude Code lets an MCP (Model Context Protocol) server take at startup. Raise it when a connection times out at startup. A stdio server, which runs as a local process, can be slow on its first run while `npx` downloads the package.

```bash
MCP_TIMEOUT=120000 claude
```

In PowerShell, the variable is set before the command, on the same line:

```powershell
$env:MCP_TIMEOUT = "120000"; claude
```